**I only have the lite report builder for my Claude eval loop. How do I fill in the cost columns?**

You compute them yourself. In the hill-climb status table, which has one row per round of changes, both `$/run` and `spend` come from a value called `cost_usd`. The full report viewer derives `cost_usd` when it is on disk. Without it, you work out `cost_usd` from each result row's `model` × `usage`, that is, the usage recorded on the row priced for the model named on that same row. The rows to read are the per-case results in each round's `vN/results.jsonl`. Once you have `cost_usd` for them, both dollar columns are built from it.